**My environment has an older `claude-agent-sdk`. Will any version do for the scheduled repository reviewer recipe?**

No, you need release 0.2.140 or later. That is the release in which the `claude-agent-sdk` Python package added the typed `ResultError`, and the Claude Cookbook recipe "Build a scheduled repository reviewer" catches that exception on its failure path. Upgrade with:

```
pip install -U "claude-agent-sdk>=0.2.140"
```

The recipe has two other tool requirements. Your interpreter must be Python 3.11 or later, and you need an Anthropic API key for the live review runs.